**Q: I've got some enormous PDFs. My habit is to load the whole file into memory and work from there. Is that what the PDF skill in Anthropic's research agent demo recommends too?**

No, it recommends the opposite. The performance tips in the pdf skill reference (`research-agent/.claude/skills/pdf/REFERENCE.md` in anthropics/claude-agent-sdk-demos) give three pieces of advice for large PDFs. The first is to use streaming approaches instead of loading the entire PDF in memory. The second is to split large files with the qpdf command `qpdf --split-pages`. The third is to process pages individually with pypdfium2, the Python binding for Chromium's PDFium library.